Adding repositories or plugins through the Claude Tag API, and adding or updating credentials or domain entries, requires an organization that is enabled to run Claude's sessions in the cloud. Without that, those requests fail with status `403`, and the Anthropic account team is the contact for finding out which changes are allowed. The error code for this case is `remote_sessions_not_enabled`. Access to the Claude Tag API is in beta and restricted to Claude Enterprise organizations.